**`ZOOM_REDIRECT_URI`**

`ZOOM_REDIRECT_URI` is the `.env` key that holds the OAuth callback URL of a Zoom Phone integration. The Zoom Phone environment variable reference in the partner-built Zoom plugin for Claude gives its required status as "Yes (user OAuth)", so the requirement applies to apps that use user OAuth. Its value is found in Zoom Marketplace, in the OAuth redirect/allow list.

```
ZOOM_REDIRECT_URI=
```